**Q: Abo Fles only routes models, nothing else. Correct?**

No. Choosing a Claude model and effort for each subagent is the headline job of the Abo Fles plugin, but its Claude marketplace listing names four more things that it includes: specialist reviewers, a question judge, a git guard and a work memo. Among the reviewer agents listed are `abofles-cleancoder`, `abofles-compliance` and `abofles-data`, each of which returns PASS or FAIL with evidence. The memo shows up in other parts of the plugin too: the `/guide` command draws on it when suggesting what to do next, and the `abofles-close` agent judges decisions and standing rules from the chat against it.